# Design note: what limits computer use in Claude Desktop

Computer use lets Claude in the Code tab of Claude Desktop drive apps on your actual macOS or Windows desktop rather than inside a sandbox. Pro, Max, and Ultra plans have it, and Team and Enterprise have it in public beta. Some of its limits are fixed, and others are settings.

**Fixed: the access tier.** An app's category decides what Claude may do in it. Browsers and trading platforms are View only, meaning that Claude sees them in screenshots. Terminals and IDEs are Click only, which permits clicking and scrolling but rules out typing and keyboard shortcuts. Most other apps get Full access: click, type, drag, and keyboard shortcuts. You can't raise or lower a tier, so screen control won't type a command into a terminal. Claude uses Bash for shell commands.

**Adjustable: Denied apps.** This list sits in the **Computer use** section of **Settings > Capabilities**. Requests for a listed app are rejected and you see no prompt. The list blocks direct interaction only, and Claude may still affect a denied app indirectly through what it does in an allowed one.

**Adjustable: Unhide apps when Claude finishes.** Computer use can run in the background in approved apps on macOS 15 or later, and on Windows with a Pro, Max, or Ultra plan. When it isn't running in the background, Claude hides your other windows during the work, which confines it to the approved app. The hidden windows are restored at the end. Turning this setting off, in the same section, skips the restoration.